Before a campground-reservation assistant goes live, the network administrator wants a list of the requests that Anthropic will send to the company's identity servers. The answer depends on one setting.

The assistant authenticates with Claude Platform's Workload Identity Federation, exchanging an identity provider's JWT for a short-lived Claude API token. To verify the signature, Anthropic needs the issuer's public keys (the JWKS), and the registered issuer's `jwks.type` decides how it gets them:

| `jwks.type` | What Anthropic fetches |
| --- | --- |
| `discovery` (default) | The OIDC discovery document, then the JWKS at the `jwks_uri` listed in it |
| `explicit_url` | The JWKS at the configured `url`, and nothing from `issuer_url` |
| `inline` | Nothing, because the keys are supplied in the configuration |

With `inline` there is no outbound request and also no automatic key refresh, so rotated keys must be entered by the team.